An amateur cyclist changed how he eats last autumn and now wonders whether his blood sugar has settled since then. He also wants to look at yesterday alone, when a long ride was followed by a big plate of pasta.

Both views are available through the Levels connector, which brings data from Levels, a service that connects a continuous glucose monitor, food logs and lab results, into Claude. For a single day he can see daily stats, glucose readings and spikes, along with meals and other Logs, which are his recorded entries. His Zones and check-ins are viewable too. For the longer question he can look at long-range trends, which reach up to 12 months. A diet change made last autumn falls inside that window, while one made two years ago would lie beyond it.